**In the postmortem template from Anthropic's Engineering plugin, I assumed "5 Whys" meant listing five separate reasons for the outage. Is that how it works?**

Not quite, because the five questions form a chain. In the incident-response skill's postmortem template, the first question asks why the symptom happened, each later one asks why the previous cause happened, and the fifth reaches the root cause:

```markdown
1. Why did [symptom]? → [Because...]
2. Why did [cause 1]? → [Because...]
3. Why did [cause 2]? → [Because...]
4. Why did [cause 3]? → [Because...]
5. Why did [cause 4]? → [Root cause]
```

Follow-up work goes in a separate Action Items table, which has columns for action, owner, priority and due date. Priority is given as P0, P1 or P2.